**Three places that decide an agent's web reach**

An agent's access to the web can be narrowed at the organization level, at the tool level and at the environment level. The organization has web search and web fetch settings in the Claude Console. Each tool has a domain list of its own. A `limited` cloud environment adds its allowed hosts. In Claude Managed Agents (beta), the tools subject to these limits are `web_search` and `web_fetch`, and Anthropic's servers run them, not the sandbox.